Devon, a teaching assistant who builds small tools for a history department, has a long transcript of an oral history interview. Before sending it to Claude, he wants to know how large it is in the units the model works with, which are tokens.

A dedicated endpoint in the Claude platform's beta Messages API answers that question:

```
POST /v1/messages/count_tokens
```

Its job is to count the number of tokens in a Message. It sits under the same path as the Create a Message endpoint, `POST /v1/messages`, but the two do different work. `POST /v1/messages` has the model generate the next message in a conversation, while `POST /v1/messages/count_tokens` reports a token count. Devon calls the one ending in `count_tokens` when he wants the size of his transcript measured.